`get_final_message()` on a stream from `client.messages.stream()` in the Anthropic Python SDK still works after the context manager has exited. One condition applies: the entire stream must have been consumed while the code was inside the context manager. The call then returns the accumulated message.

```python
from anthropic import AsyncAnthropic

client = AsyncAnthropic()

async with client.messages.stream(
    max_tokens=1024,
    messages=[{"role": "user", "content": "Say hello there!"}],
    model="claude-sonnet-5-6",
) as stream:
    async for event in stream:
        if event.type == "text":
            print(event.text, end="", flush=True)

accumulated = await stream.get_final_message()
print("accumulated message: ", accumulated.to_json())
```